**Doesn't the approval flow screen out organizations that can't be billed? I thought a finished link meant we were clear.**

Not entirely. With linked billing in Claude Platform OAuth (beta), two kinds of organization can link and still get 403 `user_profile_not_billable` when you bill them.

Some organizations billed through a cloud marketplace can link, but they aren't eligible, because a customer must pay Anthropic directly. Every request billed to them gets this error.

A new organization can also link before setting up billing. Have the customer buy credits on their [Billing page](https://platform.claude.com/spending/billing), then resend. The purchase can take some time to apply, so you may need to try again later.

You can't see an organization's status from your side. Ask the customer how their organization pays for its Claude API usage.